An engineer reviewing a reporting workflow needs to know exactly which data points come back for each unknown counterparty in TRES Finance. The `tres-export-3rd-party-contacts` skill in the TRES Finance plugin asks the GraphQL query `accountTxsSummary` for this selection:

```graphql
totalCount
results {
  accountIdentifier
  displayName
  inflowTxCount
  outflowTxCount
  inflowFiatValue
  outflowFiatValue
}
```

`totalCount` sits at the top level and tells the skill when pagination is finished. Each item in `results` has six fields. `accountIdentifier` is the address itself, and `displayName` is requested alongside it. `inflowTxCount` and `outflowTxCount` supply the Inflow Txs and Outflow Txs columns of the workbook's "Address details" tab, while `inflowFiatValue` and `outflowFiatValue` supply Inflow USD and Outflow USD. The API returns no network field, so none is requested.